**`Unable to connect to API (INVALID_PURPOSE)` in Claude Desktop on 3P**

`Unable to connect to API (INVALID_PURPOSE)` is the session error that follows when the agent refuses a private root or intermediate certificate. The agent is the Claude Code engine that Claude Desktop on 3P (third-party inference) runs for sessions in the Claude and Code tabs. In Claude Desktop 19.28495.1 or later, it can refuse a certificate that isn't marked as a certificate authority, or one whose extended key usage leaves out server authentication. The error can appear even if **Test connection** passes.